**How the AI Fluency Index classified conversations**

Anthropic's AI Fluency Index, published February 23, 2026, measured how often people on Claude.ai showed behaviors associated with skilled human-AI collaboration. The measurement ran through Anthropic's privacy-preserving analysis tool, and no personally identifiable information appears in the resulting analysis.

The tool works from the bottom up. It condenses user conversations into short, high-level summaries of what the person was doing, such as "troubleshoot code" or "explain economic concepts." Usage patterns emerge from those summaries.

On top of this tool, Anthropic ran 11 separate binary classifiers, one for each behavioral indicator that can be observed directly in a chat. A binary classifier returns one of two answers for a conversation: the behavior is present, or it is absent. Because each of the 11 classifiers made its own call independently, one conversation could register several fluency indicators at once. A chat in which a user both refined a draft and questioned Claude's reasoning would count toward both indicators.

Two models divided the labeling work. Claude Sonnet 4 performed the behavioral classification, deciding whether each indicator appeared, while Claude Haiku 3.5 detected the language of each conversation.